**We run Claude Enterprise with a parent organization and several child organizations. I assume I have to switch on the verified-domain connector restriction in each child separately?**

No. "Restrict verified-domain connectors to your enterprise" is managed at the parent organization level and applies to all child organizations, so it covers your entire Claude Enterprise. Once it's on, only Claude accounts in your Enterprise organization can connect supported connectors, such as Slack or Google Drive, using an email address on your verified domains.

The setting is available to Owners, Primary Owners, and custom roles with the Identity & Access permission set to Manage, and it requires at least one verified domain.